**Wrong token, no access, or no routine: which error appears**

Suppose a CI job tries to trigger a Claude Code routine (a saved prompt, repositories and connectors on Claude Code on the web) with a token generated for a different routine, or with no bearer token in `Authorization` at all. The reply is 401 `authentication_error`. If the account or organization has no access to the endpoint, the reply is 403 `permission_error`. A request aimed at a routine that does not exist gets 404 `not_found_error`. These codes belong to the experimental routine fire endpoint, `POST /v1/claude_code/routines/{routine_id}/fire`.